**A user edits the filters halfway through a session list**

In an interface over `GET /v1/sessions` for Claude Managed Agents (beta), someone on page three may change the view. Asking for more rows through `limit` is fine with the current cursor, and so is adjusting most filters. Narrowing the date range is riskier: if the cursor's position falls outside the new `created_at` filter, the request fails with a 400 error. Flipping the sort fails in the same way, since the opaque `page` cursor carries the `order` it was created under.